The `request_counts` object sorts the requests of a Message Batch into five counters named `processing`, `succeeded`, `errored`, `canceled` and `expired`. It is part of the batch object returned by Claude's Message Batches API, which runs Messages requests asynchronously. For a batch of two requests, the creation response places both under the first counter:

```json
"request_counts": {
  "processing": 2,
  "succeeded": 0,
  "errored": 0,
  "canceled": 0,
  "expired": 0
}
```